MYOB, as described by the cash-flow-snapshot skill in Anthropic's small-business plugin, supplies only the accounts receivable (AR) and accounts payable (AP) legs of a forecast. It is read-only, has no bank or cash balances, and its reporting reaches back three financial years. The skill has Claude pull AR aging, payables, sales totals and standard payment terms from MYOB, then ask the owner for the bank balance or take it from a processor. When nobody can supply a balance, the forecast is headed "no opening balance — net change only".